**Q: One of my contacts shows up steadily across several channels, and another just woke up after months of silence. What does the Common Room plugin make of each?**

Both patterns are relationship signals in the Contact Signals Interpretation Guide, a reference file for the Common Room plugin's contact-research skill. Consistent activity across multiple channels marks a champion or a highly engaged user, so the guide rates your first contact as high-value. For the second, it reads an activity spike after dormancy as a sign that something changed, and its instruction is to investigate why. The guide doesn't say whether that change is good or bad news, only that it calls for a look into the cause.